# Transcript of a pairing session: adapting a billing request for signing in with Claude

Two developers, Ines and Tomasz, are turning request-building code written for Linked billing into code for signing in with Claude, a beta feature.

**Tomasz:** How much of the billing code carries over?

**Ines:** A fair amount. Endpoints, client authentication, token requests, lifetimes, redirect URI rules, and term definitions are shared. Wherever sign-in has a rule that differs from the shared one, we go with the sign-in rule for these requests.

**Tomasz:** The builder adds `connection_type` every time.

**Ines:** Remove it, along with `connection_auth_target` and `user_profile_id`. Sign-in uses none of the three. And `request_uri` should appear only if we made a pushed authorization request first, carrying the value which that endpoint returned.

**Tomasz:** In billing, the approval page makes people pick an organization. Does that happen here?

**Ines:** Not when the request has no `connection_type` and sticks to the sign-in scopes, which are `openid`, `email`, `profile`, and `offline_access`. That request needs no organization, so there's nothing to select. Any other request, billing included, requires one of the person's Claude organizations.

**Tomasz:** So we can't keep the app to our own organization?

**Ines:** We can. The app's **Who can link** setting is still able to limit sign-in to members of our organization.

**Tomasz:** One more. I was going to add `prompt=login` so that the settings screen always gets a fresh login.

**Ines:** It doesn't make the person sign in to Claude again, and `max_age` doesn't either. What we can do is read the `auth_time` claim, which tells us when they last signed in.